**Claude Code telemetry changes of April 28, 2026**

Numeric attributes that had arrived as strings on Claude Code's `api_request` and `api_error` OpenTelemetry log events became real numbers in version 2.1.122 (April 28, 2026). That release also gave `@`-mention resolution its own log event, named `claude_code.at_mention`. The preceding version, 2.1.121, dated the same day, enriched LLM request spans with three items. Two of them are `gen_ai.response.finish_reasons` and `stop_reason`. The third depends on `OTEL_LOG_USER_PROMPTS`, which gates it, and is called `user_system_prompt`.